Developers at a small web agency kept complaining that Claude couldn't reach this or that package mirror, so Marisol, who looks after their Macs, opened network access to every host in the Claude Desktop configuration. She never listed any project folders. A week later she wondered whether shell commands in Code sessions were still contained in some way.

In that combination they aren't. Claude Desktop builds the network sandbox for Code sessions from `allowedEgressHosts` and the filesystem sandbox from `allowedWorkspaceFolders`. When `allowedEgressHosts` contains the wildcard `*` and `allowedWorkspaceFolders` is unset, Claude Desktop turns on neither sandbox. This happens even on macOS, where both sandboxes otherwise apply.

Both conditions are part of the rule: the `*` entry and the missing folder list together. Marisol's configuration has both, so shell commands on those Macs run unsandboxed until she changes it.